**`SpendLimits.Get` and `SpendLimits.List` (Anthropic Go SDK, beta)**

`client.Beta.Organization.SpendLimits.Get` takes a context and a `spendLimitID` string, calls GET /v1/organizations/spend_limits/{spend_limit_id}, and returns one `*anthropic.BetaSpendLimit`. Its companion `client.Beta.Organization.SpendLimits.List` takes `anthropic.BetaOrganizationSpendLimitListParams` instead of an ID, calls GET /v1/organizations/spend_limits, and returns a `*pagination.PageCursor[anthropic.BetaSpendLimit]`. Both are beta methods in the Anthropic Go SDK, and both also return an `error`.

```go
one, err := client.Beta.Organization.SpendLimits.Get(ctx, spendLimitID)

page, err := client.Beta.Organization.SpendLimits.List(ctx,
	anthropic.BetaOrganizationSpendLimitListParams{})
```